A bookkeeper wants Claude to look at one client's expense spreadsheet, which is a Google Sheet. So far she has downloaded it and uploaded the copy each time. Her Google account is already connected to Claude.

The Google Drive connector lets her add the file straight to the chat:

1. Select **+** at the lower left of the message box.
2. Select **Connectors**, then **Add from Google Drive**.
3. Search for the file by name, or select it from the list.
4. Write the question and send it.

Menus differ. If hers has no **Connectors** row, she selects **Plugins**, then **Files**, then **Add from Google Drive** if it's listed. If the file list has no search box, she types the name in **Search plugins**, in the **Plugins** list. Claude works from a copy of the file made when she picks it.